The `reason` field on the Compliance API activity `org_hipaa_full_configuration_enabled` states why the unified HIPAA configuration was enabled for an organization. That configuration extends the HIPAA configuration to unified Claude, Claude Code cloud sessions and other cloud features. The field has three possible values:

- `"admin_opt_in"`: an administrator of the organization enabled it.
- `"enabled_by_anthropic"`: Anthropic enabled it for the organization.
- `"unspecified"`.

The activity is listed by `GET /v1/compliance/activities`.